A bug report lands on Viktor's desk, and the half-finished fix already lives on a branch called `fix-issue-456`. He wants Claude Code to work on that exact branch in a folder beside his repository, leaving his current files alone.

Git itself is the right tool here. By default, Claude Code's `--worktree` flag creates a worktree (a separate working directory sharing the repository's history) under `.claude/worktrees/` on a new branch, and the `worktree.baseRef` setting does not accept a branch name. When a specific existing branch or a location outside the repository is needed, Viktor creates the worktree directly:

```bash
git worktree add ../project-bugfix fix-issue-456
```

The branch must already exist in the repository. For an outside folder on a new branch, he adds `-b`:

```bash
git worktree add ../project-feature-a -b feature-a
```

He then runs `claude` in the new folder.